# Three tools compared: waterfall, three-way table and accuracy measures

The variance-analysis skill in Anthropic's finance plugin (knowledge-work-plugins repository) offers several ways to examine a gap between planned and actual results. Three of them answer distinct questions.

**The waterfall, or bridge chart, answers what drove the gap.** It visualizes variance decomposition as a series of positive and negative contributors leading from one value to another, and it rests on this data structure:

```
Starting value:  [Base/Budget/Prior period amount]
Drivers:         [List of contributing factors with signed amounts]
Ending value:    [Actual/Current period amount]

Verification:    Starting value + Sum of all drivers = Ending value
```

**The three-way comparison answers how results stand against two benchmarks at once.** Each row is a metric, for example Revenue, COGS or Gross Profit. The columns hold Budget, Forecast and Actual, followed by the budget variance and the forecast variance, each stated once in dollars and once as a percentage. A waterfall breaks one change into its causes, while this table sets several metrics side by side.

**Forecast accuracy measures answer how reliable the forecasts have been.** For one period, the skill computes `Forecast Accuracy = 1 - |Actual - Forecast| / |Actual|`. Across periods, MAPE (Mean Absolute Percentage Error) is the average of `|Actual - Forecast| / |Actual|`. The skill lays these out in a table with one row per period, such as Jan and Feb, showing forecast, actual, variance and accuracy, and ends with an average row that reports MAPE. The purpose of tracking them over time is to improve planning.

All three are workflow aids rather than financial advice, and the skill calls for review by qualified financial professionals before any analysis is used in reporting.